**Decision guide: which retention period governs a local session?**

The Compliance API for Claude Enterprise returns local sessions, the conversations that run on users' machines, for as long as their captured content is retained. Coverage of some products is in beta. Work through these questions for the organization that ran the session.

**Is HIPAA readiness enabled?**
If so, captured content is stored for 30 days from capture. A custom conversation retention period applies only if it is shorter than that. The 6-year default plays no part in these organizations.

**Otherwise, has the organization set a finite custom conversation retention period?**
The setting is on the Data and privacy page under **Organization settings** in claude.ai. Check what it covers:

| Period set for | Effect on local sessions |
| --- | --- |
| Chats | Replaces the default, whether shorter or longer |
| All data | Replaces the default, whether shorter or longer |
| Projects | None |
| Artifacts | None |

**No applicable custom period?**
Content is stored for 6 years from capture.

**Has the period changed?**
Separate visibility from storage. The endpoints stop returning activity older than the current period the moment the setting changes. Storage follows a different rule: each message is kept for whatever period was in force when it was captured. Choosing a longer period afterward brings back nothing that has already expired.

**Did the user delete the conversation?**
In Claude for Microsoft 365 and in the Claude add-ins for Google Docs, Google Sheets, and Google Slides, deletion happens on the client only. It has no effect on the API's results. There is no `deleted_at` field on a local session, and the record continues to be listed until retention removes it.